# How to move a Claude Code conversation to the background when it is refused

Claude Code can move a session to the background. This how-to covers two messages that get in the way of that, and one that appears later when you try to resume.

## If the session isn't fully saved

The message is `Can't move to the background. This session isn't fully saved to disk`. The transcript, Claude Code's on-disk record of the conversation, has writes that are failing. Work through these steps in order:

1. Run `/export` so that you keep a copy of the conversation.
2. Fix the failing transcript writes.
3. Run `/compact`, which saves a summary of the conversation.
4. Move the session to the background.

```text
/export
(fix the failing transcript writes)
/compact
```

## If the API key can't come along

You may instead read `a background session started from here isn't --bare, so it can't use this session's API key`. This is a bare mode matter rather than a disk problem. A background session launched from where you are would not run as `--bare`, so the API key of your present session is not usable in it. The `/export` and `/compact` steps above address the unsaved transcript, which is a different message.

## If `/resume` says the conversation is already running

After you run `/resume` in agent view, Claude Code may show `running in a background agent`. The conversation you picked is live in a background session. You have two options:

- Use that background session and carry on there.
- Stop that background session, then try `/resume` again.